**Why couldn't you just put a round-robin load balancer in front of several stateful MCP servers?**

The session lived on only one of those servers. SEP-2575, created on 2025-06-18, called load balancing the most critical issue with stateful Model Context Protocol (MCP). A client's session was coupled to the specific server instance holding its state. A simple stateless load balancer, such as L4/L7 round-robin, would send that client's requests to different backend servers, which would lack the correct session state. For that reason the proposal said such a balancer could not be used with stateful MCP. Its remedy was to remove the state-establishing initialization handshake so that each request could be processed independently.